# Choosing a cloud platform for the Anthropic Terraform provider

The Anthropic Terraform provider supports a different set of resources on each cloud platform, so check your list of types against the platform before you write a configuration. Types with `beta_` in the name call a beta API.

**Workspaces, agents, vaults, skills and memory:** either Claude Platform on AWS or Claude Models on Google Cloud (Anthropic managed) works. Both accept these resources, along with whatever data sources they have:

* `anthropic_workspace`, `anthropic_external_key`, `anthropic_telemetry_destination`
* `anthropic_beta_agent`, `anthropic_beta_environment`
* `anthropic_beta_vault`, `anthropic_beta_vault_credential`
* `anthropic_skill`, `anthropic_beta_memory_store`, `anthropic_beta_memory`

Both also accept `anthropic_beta_skill`, `anthropic_beta_telemetry_destination`, `anthropic_beta_workspace`, `anthropic_compliance_settings` and the `anthropic_models` data source.

**Deployments or rate limit lookups:** of those two platforms, only Claude Models on Google Cloud (Anthropic managed) offers the `anthropic_beta_deployment` resource and the `anthropic_rate_limits` and `anthropic_workspace_rate_limits` data sources. None of the three is among the types usable on Claude Platform on AWS.

**Managed Agents on Bedrock:** Claude Managed Agents on Amazon Bedrock has its own types, which are `anthropic_beta_bedrock_agent`, `anthropic_beta_bedrock_memory_store` and `anthropic_beta_bedrock_memory`, plus their data sources.

The meaning of the provider block's `workspace_id` argument also depends on the choice:

| Platform | What `workspace_id` names |
| --- | --- |
| Claude Platform on AWS | The workspace that the provider acts in, in place of `organization_id` |
| Claude Models on Google Cloud (Anthropic managed) | The workspace that the provider acts in, in place of `organization_id` |
| Claude Managed Agents on Amazon Bedrock | An Amazon Bedrock project |

On the first two platforms, the named workspace has to exist before `terraform plan` runs. The argument is not an access boundary there: what your cloud credentials can reach is set by your cloud's IAM.